**Console settings stopped applying on a managed Claude Desktop device**

When a device stops following the Enterprise Admin Console's settings and Claude Desktop uses nothing but the managed profile, one possible cause is a bad sign-in restriction value. It may contain only other organizations' IDs, or be something that the app can't read. Check `forceLoginOrgUUID` in the profile, fix the value, and restart the app. A fresh sign-in to the organization by the user is the next step if the console's settings haven't come back after the restart.